Storage, reads, writes, key operations, and any applicable network transfer are the costs to expect from keeping workspace data in a bucket in one's own cloud account. The customer's cloud provider bills for them. Anthropic itself charges nothing for the feature, which is customer-owned storage in the Enterprise Frontier Safeguards (EFS) beta.